# How to explain why a metric moved

These steps follow the `performance-insights` skill of the merchant agent in Anthropic's commerce-agents repository on GitHub.

1. **State the movement.** Open with what moved, by how much, and against which baseline.

2. **Confirm it before explaining it.** A partial period, a gap in the series or an unusual baseline may itself be the explanation. If so, say that and stop. To spot a partial period, look at the latest date in the returned series, which is the latest date the data covers. A period running past that date is partial, so either compare it with the matching part of the baseline or say that the comparison is partial against complete and give both end dates.

3. **Locate it.** Query by segment, then name the segment that accounts for most of the movement and give its share. When an average is falling and the series show which case applies, say whether it reflects a lower level or a cheaper mix.

4. **Check candidate causes against tool data for the same dates.** The candidates the skill lists are campaign windows, stockouts or sell-outs, and price moves that are applied or pending. The business snapshot will not supply every figure involved: stock and margin come from `get_pricing_context` and `get_listing`, while campaign spend and revenue come from `get_campaign_performance`.

5. **Decide between cause and correlation.** Two conditions must both hold before something is called the cause: its timing lines up with the movement, and the movement sits in the segment it would affect. Otherwise, report a correlation and name the read that would settle the matter.